**An async skeleton for schema-constrained Claude calls in Rust**

Because a Messages call in the Claude Rust SDK is awaited, the program around it runs asynchronously. A complete raw-schema request for structured outputs (a reply that follows a JSON schema sent with the request) needs a client, a user message, the request types and `serde_json`.

```rust
use anthropic::{
    Client,
    types::messages::{JsonOutputFormat, MessageCreateParams, MessageParam, Model, OutputConfig},
};
use serde_json::{Value, json};

#[tokio::main]
async fn main() -> anthropic::Result<()> {
    let client = Client::from_env()?;
    let format = JsonOutputFormat::new(json!({
        "type": "object",
        "properties": { "topic": { "type": "string" } },
        "required": ["topic"],
        "additionalProperties": false,
    }));
    let params = MessageCreateParams::builder()
        .model(Model::ClaudeOpus5_6)
        .max_tokens(1024)
        .messages([MessageParam::user("Name the topic: my invoice is late.")])
        .output_config(OutputConfig::new().format(format))
        .build();
    let response = client.messages().create(params).await?;
    let result: Value = response.parse_output()?;
    println!("{result:#}");
    Ok(())
}
```

The client comes from `Client::from_env()?`, the user turn from `MessageParam::user()`, and the request types from `anthropic::types::messages`.